**The hill-climbing caveat to eval sizing**

The hill-climbing caveat applies when it is already known that a Claude app's eval will drive repeated rounds of improvement. In that case, keeping the set short enough to review is no longer the only sizing test; the set must also be able to detect the hoped-for change. The check places the eval's noise floor, about `1/sqrt(n·reps)` for a pass-rate over `n` cases and `reps` repetitions, next to the improvement the developer would act on. Skipping it risks learning after several paid rounds that the eval could never have seen the win.